# How to Lay Out the Income Statement with the 3-statement-model Skill

The 3-statement-model skill belongs to the model-builder agent plugin in Anthropic's GitHub repository anthropics/financial-services. Its formula reference, `references/formulas.md`, gives standard structures for all three financial statements plus checks that tie them and their schedules together. These steps follow its income statement structure.

1. Put Net Revenue on the top line and show its growth % beneath it.
2. Subtract Cost of Revenue, shown also as a percentage of Net Revenue. The result is Gross Profit, reported with Gross Margin %.
3. Deduct five expense lines in this order: S&M (sales and marketing), G&A (general and administrative), R&D (research and development), D&A (depreciation and amortization) and SBC (stock-based compensation). Show S&M, G&A, R&D and SBC as percentages of Net Revenue.
4. Report the result as EBIT with its margin, followed by EBITDA with its margin.
5. Take off Interest Expense to reach EBT, meaning pre-tax income.
6. Subtract NOL Utilization, which comes from the net operating loss (NOL) schedule and reduces taxable income. This gives Taxable Income.
7. Subtract Taxes, computed as Taxable Income × Tax Rate, and report Net Income with Net Income Margin %.

Step 6 depends on the NOL schedule, which the reference tests with four checks:

```
NOL Utilization Cap:    = NOL Utilized ≤ EBT × 80%       (must be TRUE for post-2017)
NOL Non-Negative:       = Ending NOL Balance ≥ 0         (must be TRUE)
NOL Starting Balance:   = Beginning NOL (Year 1) = 0     (must be TRUE for new business)
NOL Accumulation:       = NOL increases only when EBT < 0 (losses generate NOL)
```

Two of these carry conditions: the 80% cap is stated for post-2017, and the zero starting balance is stated for a new business.